**I assumed a one-turn system reminder expires as soon as Claude replies. Is it gone when I continue after `pause_turn`?**

It is still there. On the Claude Messages API, a turn-scoped system message (`clear_at: "next_user_message"`, beta header `mid-conversation-system-clear-at-2026-08-21`) stops rendering only when a user message follows it. Assistant turns have no effect. Continuing an assistant turn that paused with `pause_turn` adds no user message, and neither does a server-side tool loop, so the model keeps receiving the reminder during that continuation.

Client-side tool loops differ, because each message of `tool_result` blocks that you send is a user message and clears the earlier reminder. To keep the reminder visible there, append a new copy after each `tool_result` message and leave the old copies in place.